**`--startup-timeout-min` and `SDKStartup: SSE` log lines**

`--startup-timeout-min`, 15 minutes by default, must pass before a Claude Code self-hosted runner's log can confirm that a proxy blocked a session's first message. The runner then stops the session and logs a line containing `no child output for` and ending `— releasing`. Next, search for `SDKStartup: SSE`. Those lines follow a `finished: interrupted` line, and most lack timestamps, so a log collector may place them elsewhere. This applies to v2.1.287 or later at the default `--log-level info`; older runners log the lines later or never. Self-hosted environments are in public beta on Team and Enterprise plans.